# How to find out which Claude Tag commands you can use

Claude Tag commands are exact `!` words sent right after `@Claude`. The full set lets you list commands, get a channel's settings link, restart a stuck or wrong-context session, check whether Claude is still working, mute or unmute a thread, toggle fast mode, send feedback, list a channel's routines, and fork a thread's conversation into a new thread in this channel or another. You may not have all of them.

**1. Ask Claude for the list.**

```text
@Claude !help
```

The reply names the commands Claude understands in your workspace. A colleague in a different workspace may see a different list, because a command can be enabled for some workspaces and not for others.

**2. Check whether the channel is shared.** A Slack Connect channel is one shared with another company. Only five commands work there: `!help`, `!mute`, `!unmute`, `!restart`, and `!fast`. People from the other company are limited further, to `!help` alone.

**3. Note which commands accept input.** `!fast` controls fast mode, which gives faster output at a higher cost per token, and it runs by itself or with `on` or `off`. `!feedback` and `!fork` take text after the command word. `!scheduled` takes a channel mention or a channel ID.

```text
@Claude !fast
@Claude !fast off
```

Of those four commands, `!fast` is the only one that works in a Slack Connect channel. If you need `!feedback`, `!fork`, or `!scheduled`, use them somewhere other than a channel shared with another company.